An on-call engineer, Hana, gets an alert that a customer's own Cloud Storage bucket is no longer being applied for Claude on Google Cloud's Agent Platform. She assumes someone changed a bucket setting and begins searching the project's change history.

The region's status tells her to look elsewhere. She retrieves the user profile's Google-managed data controls from the Claude API with `GET /v1/user_profiles/{user_profile_id}/providers/google/data_controls`, sending `google-managed-data-controls-2026-09-01` in the `anthropic-beta` header because the endpoint is in beta. The region's entry in `storage.status` reads `type: "suspended"`.

This status, `BetaGoogleManagedStorageRegionSuspended`, means Anthropic has withdrawn or paused its approval of customer-owned storage for that user profile, so the region does not apply the storage control. The object has `type` and `effective_bucket` but no `failed_checks`. A region that starts or stops reading `suspended` also leaves the controls' `updated_at` timestamp unchanged.